Supersql, a plugin in the Claude marketplace, has one requirement for work on a person's own databases: the Supersql app must be on that person's Mac. Its listing explains the reason directly, saying that Claude cannot reach those databases without the app. The listing also states that Supersql never asks for a password.